# Design note: retry and timeout policy for a service on the Anthropic TypeScript SDK

**Context.** Our Node.js service calls the Claude API through `@anthropic-ai/sdk`. This note records which built-in behavior we rely on and what we override.

**Built-in retries.** Out of the box the SDK makes up to three attempts: the original plus two retries. Eligible failures are 408 Request Timeout, 409 Conflict, 429 Too Many Requests, 5xx server errors, timeouts and connection errors. We add no retry loop of our own.

**Server guidance.** An `x-should-retry` response header, valued `true` or `false`, overrides the status code in the retry decision. The delay between attempts comes from `retry-after`, with a short exponential backoff used otherwise.

**Overrides.** Both `maxRetries` (default 2, and `0` disables retries) and `timeout` (milliseconds, default 10 minutes) can be set on the client or in a call's second argument. We set a one-minute client timeout and loosen it for one background job:

```typescript
const client = new Anthropic({ timeout: 60 * 1000 });

const message = await client.messages.create(
  {
    max_tokens: 1024,
    messages: [{ role: "user", content: "Hello, Claude" }],
    model: "claude-opus-5-6"
  },
  { timeout: 120 * 1000, maxRetries: 5 }
);
console.log(message._request_id);
```

**Consequence for latency.** The `timeout` value bounds each attempt separately, so a call that is retried can last longer than the configured number.

**Logging.** We store `message._request_id` for each call. The SDK fills it from the `request-id` response header on objects returned by most methods, including `client.messages.create()`, and we include it in any report to Anthropic.